Missing region codes are normal when reading customer-managed encryption key settings for Claude on Google Cloud's Agent Platform through the Claude API's beta Google-managed data controls. If no key is configured for a region, that region is absent from the map of region codes to `ekey_...` External Key IDs, named `external_key_ids`. If the organization is not offered a region, it may be absent from the per-region `status` map. These two maps belong to the `cmek` control when its `type` is `enabled`.